**Q: So I left Claude Code on a long job, went to lunch, and came back to find it had been sitting on a permission prompt the whole time. Is there a way to make it keep going when I'm not there?**

Use `permissions.denyInsteadOfPrompting`. This Claude Code setting denies any tool call that would otherwise wait on a permission prompt, so a session that nobody is watching keeps working. Note the direction: those calls are denied, not approved.

Placement is restricted. The key can go only in user settings (`~/.claude/settings.json`) or in the managed settings that an organization deploys. It isn't available in the project file `.claude/settings.json` or the local file `.claude/settings.local.json`.